**Do I have to leave the Claude window open on my Mac all day?**

*I just turned on the double-tap Option thing, but my screen is crowded enough already. Does the Claude window need to stay up for it to work?*

The window doesn't need to be visible. That shortcut belongs to quick entry, the Claude Desktop feature on macOS that opens a text box for messaging Claude from any app. Quick entry does depend on Claude Desktop being installed and running, but running in the background is enough. You can keep the Claude window out of sight, work in another application, and double-tap Option when you have a question. Quitting Claude Desktop is different, because quick entry needs the app to be running. The quick entry features also require macOS 12 or later.